Granola is a meeting notes product that its Claude Marketplace listing, at claude.com/marketplace/plugins/granola, describes as "the AI notepad for meetings." The listing presents Granola as something a user can add to Claude through an "Add to Claude" link. Once it is added, the user can ask Claude about their meeting notes, their transcripts and the context of their meetings. Access to transcripts requires a Granola Business or Enterprise plan.